On Thursday night, a startup founder named Wei asked for a slide deck for an upcoming pitch, then closed the app and went to bed. The next morning on the train, he wants the deck without hunting through a long string of messages.

He made the request in Claude Duet (research preview), a proactive agent that runs on its own computer in the cloud and can keep working after the app is closed. Finished work appears in the Make tab, one of the tabs at the bottom of the screen in the Claude Duet phone app. That covers results like a research brief, a financial model, a slide deck, or a dashboard.

Wei taps Make and looks for the deck there. Bigger results come back as files he can review and edit. If it isn't finished yet, the Tasks tab shows what Claude Duet is still working on.